**`tunnel_domain` and its value**

`tunnel_domain` is the proxy setting that takes the domain of an MCP tunnel (research preview on Claude Platform). You do not pick this domain. It is assigned automatically when the tunnel is created in the Claude Console, has the form `abcd1234.tunnel.anthropic.com`, and is displayed on the tunnel detail page. The same domain is used in the SAN (subject alternative name) of the server certificate, so record it before deploying, with or without programmatic access.